Step 3 of the board-minutes skill, titled "Materials," is the point where Claude is told to ask for the meeting's documents. The skill belongs to the corporate-legal plugin in Anthropic's claude-for-legal GitHub repository. Claude is to request the agenda, any pre-read materials, and any board slides or management presentation, because the agenda items and resolutions in the minutes are drawn from them. The skill's scripted request tells the user, "Even a rough agenda is enough to structure the minutes."